**Should Claude's introductory sentence be stripped before sending tool results?**

Leave it in. When a Claude API response announces its plan, for instance "I'll check the current weather in San Francisco for you.", and then calls `get_weather`, both pieces belong to one response: a `text` block and a `tool_use` block under `stop_reason` `tool_use`. Code that builds the next request copies them together without edits, placing them after the prior conversation:

```json
{
  "role": "assistant",
  "content": [
    { "type": "text", "text": "I'll check the current weather in San Francisco for you." },
    {
      "type": "tool_use",
      "id": "toolu_01A09q90qw90lq917835lq9",
      "name": "get_weather",
      "input": { "location": "San Francisco, CA", "unit": "celsius" }
    }
  ]
}
```

That message's `content` is the response's `content`, unchanged.